In the Brand Voice plugin's Tone-by-Context Matrix, a table of tone settings per content type, discovery calls are set at Medium formality, Medium-High energy and Medium technical depth ("Ask more than tell"). Demos and presentations take Medium-High formality, High energy and High technical depth ("Show, don't just describe"). Follow-up emails take Medium formality, Medium energy and Low-Medium technical depth ("Add new value each touch").